While tidying runner configuration, Fatima, a network engineer at a retail chain, finds a variable set to zero that a colleague added months ago. The runners handle Claude's automated pull request fixes, and their traffic passes through the company gateway. She wants to know whether the line should stay.

The runners belong to a self-hosted environment for PR Steward, which pushes commits to address review feedback and attempts to fix failing checks. The variable is `CLAUDE_CODE_AUTO_MODE_SERVER`, set to `0`, and it is a temporary setting.

Order matters for the cleanup. Fatima first makes sure that any proxy or gateway passes auto mode's server review through. Then she removes the variable. She also checks versions: PR Steward needs Claude Code v2.1.317 or later on runners, and v2.1.345 or later from February 16, 2027.